# Why long conversations get slower to start, and what trimming does about it

A conversation on the Claude API grows with each turn, and any input token that is not read from the cache lengthens time to first token (TTFT) on each call that carries it. Where the user is waiting for the first words, a smaller input is a real latency lever. Where the wait that matters is the finished task, writing output usually takes most of the time, and the smaller input shows up mainly as lower cost.

Trimming is one of three ways to give Claude less to read; the other two are deferring input and making access to data efficient. It covers four actions:

1. Delete the parts of the prompt that the task does not use.
2. Audit instructions, skills and tool descriptions that were written for older models.
3. Send images at the resolution the task needs.
4. Apply context editing in a long conversation.

Context editing clears older content on the server. Each clear has a price: the cache restarts at the point of the clear. Many small clears pay that price many times, so each one should remove enough to justify its restart. Cleared content may also have held something the model needed later, which is why recall is checked on the eval. An application that uses a message thread should check how threads and context editing interact before turning it on.

These changes edit `system` or `tools`, so they belong between conversations. Any of them can also add a call or add tokens elsewhere, and the eval determines which ones stay.